`id` and `version_id` are two separate string fields in `ArtifactRetrieveResponse`, the object that the Claude Compliance API uses for artifact version metadata. The `id` field holds the artifact ID, for example `claude_artifact_abc123`. The `version_id` field holds the artifact version ID, for example `claude_artifact_version_abc123`.

```
id: string
version_id: string
```